**`BetaInputTransformation`**

`BetaInputTransformation` is the type of one entry of `input_transformations` in the Claude beta Messages API. It is a union of two types, `BetaThinkingDroppedInputTransformation` and `BetaThinkingMismatchAllowedInputTransformation`. An entry records one of two things: a change the API made to the request's input before showing it to the model, or a block that failed a binding check and was still shown to the model unchanged. The entry's `type` field says which of the two it is.

```
BetaInputTransformation =
    BetaThinkingDroppedInputTransformation
    or BetaThinkingMismatchAllowedInputTransformation
```